**Q: I'm writing my first `gateway.yaml` for the Claude apps gateway. What's the least I can put in to hook up our single sign-on?**

The `oidc` block connects the Claude apps gateway to your identity provider (IdP) over OpenID Connect, and it always needs two fields. `issuer` is the OIDC discovery base, which must serve discovery at `/.well-known/openid-configuration`. `client_id` comes from the OAuth client you registered with the IdP.

A third field, `client_secret`, comes from the same registration. It is required unless `token_endpoint_auth_method` is `private_key_jwt` (certificate client authentication), and in that case you leave it out. Reference the secret through an environment variable or a file instead of writing it into the YAML.

```yaml
oidc:
  issuer: https://idp.example.com
  client_id: claude-gateway
  client_secret: ${OIDC_CLIENT_SECRET}
```